**No Kubernetes here, just Compose on one box. What's the whole routine for replacing a leaked tunnel token?** *Claude Enterprise MCP tunnel. The Owner already revoked the old connect token and sent me a new one.*

Three steps, all run from the install's deployment directory:

1. Write the new connect token (the credential the host uses to connect) to `data/connect-token`.
2. Force-recreate the `tunnel-client` service.
3. Read that service's log.

```bash
docker compose up -d --force-recreate --no-deps tunnel-client
docker compose logs tunnel-client
```

The log has to show `relay authenticated` and no `at capacity` line. If it doesn't, find the cause in the tunnel client errors. A host that used the revoked token stays disconnected until it gets its new one, so each such host needs its own token and its own pass through these steps.